**`create_subagents` tool definition**

`create_subagents` is a custom tool that the lead agent receives in the Claude Cookbook's async subagents pattern (Anthropic Python SDK with `asyncio`). It spawns helper agents and returns immediately; the helpers run concurrently in the background, in parallel with the lead. The string `base_instruction` is required. The array of strings `per_subagent_instructions` is optional and limited to 10 items.

```python
"input_schema": {
    "type": "object",
    "properties": {
        "base_instruction": {"type": "string"},
        "per_subagent_instructions": {
            "type": "array",
            "items": {"type": "string"},
            "maxItems": 10,
        },
    },
    "required": ["base_instruction"],
},
```